**Q: Our Claude Platform workspace is on legacy zero data retention. Can I add my own encryption key on top of that?**

No. On Claude Platform, customer-managed encryption keys (CMEK) and legacy zero data retention (Legacy ZDR) can't share a workspace. The reason follows from what each one does. CMEK encrypts stored data, and under Legacy ZDR on Claude Platform, Anthropic doesn't store your prompts or responses. A key attaches only to a workspace that has Standard data retention (30 days) or one that uses Enterprise Frontier Safeguards (EFS, in beta). The limit applies per workspace, so a Legacy ZDR organization can switch one workspace to Standard data retention for CMEK and leave the others on Legacy ZDR.